**Q: Our system prompt is big but cached. It's exempt from the compaction threshold, yes?**

It counts. Compaction at a token threshold on the Messages API, which summarizes the conversation once the prompt reaches a trigger size, measures the whole prompt. That total includes the system prompt, tokens read from the prompt cache, and tokens written to it, so caching a block does not remove it from the count.

Anthropic checked this directly on Claude Haiku 5.5. Its main October 21, 2026 sessions used a 5,000-token system prompt, and three extra sessions used a 22,000-token system prompt with a 50,000-token trigger. Those three showed that the system prompt counts toward the trigger. When you choose a trigger, size it against the system prompt plus the conversation.